**Is reasoning gone for good after Claude refuses and another model answers?**

No. The gap lasts only while the substitute is answering. On Claude Platform, the models permitted to take over after a refusal, called fallback models, are all unable to read the thinking blocks of the model that refused. Once requests land on the originally requested model again, thinking from both is read. A switch loses reasoning permanently only when your own code removes the blocks from the history.